**Candidates aside, what other records can an assistant pull through the Workable MCP server? I'm on the HR side and care more about staff and open roles.**

Employee, event, job and account data each have retrieval tools. The Workable listing on the Claude marketplace shows `get_employees` and `get_employee` for employees, `get_events` and `get_event` for events, and `get_jobs` and `get_job` for jobs, so each of those three comes in a plural and a singular form. Account data is covered by `get_account_custom_attributes`. These seven are among the 40+ tools that the listing attributes to the Workable MCP server, which links an AI assistant directly to Workable.